Jonas, a network engineer at a furniture retailer, is updating proxy rules because buyers will soon see web pictures inside Claude's answers. He wants to know which hosts the laptops will contact and what each one receives.

The feature is image search with Brave in Claude Desktop on third-party (3P), version 20.10192.0 or later. It works in the Claude tab when the built-in `websearch` server's `provider` is `brave` and `mcpAppWidgetsEnabled` is `true`. The traffic has three parts:

- Claude Desktop sends the search terms to `api.search.brave.com`, together with the Brave key.
- It then loads small copies of the images from `imgs.search.brave.com`, without the key.
- The inference provider, which serves the model, gets the search terms and the image titles as part of the conversation. The images aren't part of it.

Jonas opens both Brave hosts in the firewall and proxy.